"Share" in a skill's three-dot menu (...) sends a skill you created to colleagues on a Claude Team or Enterprise plan. After selecting it, enter names or emails for specific people, or pick a group your organization has already set up; groups are Enterprise only and require the Share with groups toggle. Click "Share" to finish. Recipients see the skill grayed out in their skills lists until they enable it, except that on Enterprise plans a skill shared with specific people can arrive already turned on.